**Q: Have an eligibility list ID. Which Claude API call reads that single version?**

Use Get Eligibility List, part of the Claude API's beta User Profiles area. It reads one version of an eligibility list, identified by the ID that you put in the path:

```
GET /v1/user_profiles/eligibility_lists/{eligibility_list_id}
```

Replace `{eligibility_list_id}` with the ID of the version you want to read. Only platforms that Anthropic has approved for this can call the endpoint. Downloading the version's file is a separate operation, Download Eligibility List, which uses the same path with `/content` on the end.